Twice this week, Claude Code paused to summarize while a fintech developer was mid-debugging. Separately, she spent a dozen turns on a refactor that she now wants gone. Two commands fit. Running `/compact` at a natural break, such as between tasks, lets her choose when compaction's overhead happens instead of waiting for auto-compaction to trigger mid-task. Compaction replaces the history with a summary and works in her favor when the discarded context is no longer needed. For the refactor she wants to abandon entirely, `/rewind` to an earlier turn is the better choice. Rewinding truncates the conversation back to a prefix, the start of the request, that is already in the prompt cache, whereas compaction builds a new one.